**Question:** I just clicked Create on an admin key in claude.ai for our Claude Enterprise organization, and it's showing a long string beginning `sk-ant-api01-`. Is that the thing I'm supposed to keep?

**Answer:** Yes, and copy it now. That string is the secret of your Enterprise Admin API key, and `sk-ant-api01-` is the expected prefix for a key created in claude.ai. The full secret is displayed a single time, at creation, so you can't come back later to read it.

Store it in your secrets manager and let your program load it from there. The program sends it in the `Authorization` header as `Bearer <credential>`, or in the `x-api-key` header. An Enterprise Admin API key doesn't expire.